A sales forecasting agent unlocks a spreadsheet export function only after the user approves a forecast, so the app extends its `tools` list partway through the chat. With `prefix_mismatch_behavior` set to `"error"`, the next request comes back as a 400.

Anthropic saw this in a November 9, 2026 test on Claude Opus 5.5 and Claude Fable 5.2, using the Messages API with adaptive thinking, `high` effort, and no caching. Adding one tool to `tools` or rewording the system prompt returned the 400 error from the prefix check on thinking blocks. It happened in a conversation with no compaction, and also right after a compaction (the summarizing of a long context) whose reply held a thinking block. The test used one conversation of each kind per model.

Compaction therefore offered no safe window for these edits. Defining the export tool and system prompt at the start avoids them.